**Q: Need the detailed docs for Claude Haiku 3.5. Link?**

Claude Haiku 3.5 shares a document with Claude Sonnet 3.5. It is titled "Claude Haiku 3.5 and Sonnet 3.5 System Card", a system card being Anthropic's detailed documentation of a model. The file is a PDF hosted on www-cdn.anthropic.com:

https://www-cdn.anthropic.com/c7822cdc35ad788ec87e14b3a9d45010f1f86c38.pdf

The filename contains no model name, so you can't derive it the way you might with an address like `claude-haiku-4-5-system-card`. Bookmark it, or follow the entry on the Claude Platform Model cards page at https://platform.claude.com/docs/en/resources/overview. The same PDF is the one to open for Claude Sonnet 3.5.